**Heredocs for YAML bodies in `ant`**

A heredoc is a shell construct that feeds inline text to a command's standard input, and it is a convenient way to give multiline YAML to the `ant` CLI for the Claude API.

```bash
ant beta:agents create <<'YAML'
name: Research Agent
model: claude-opus-5-6
system: |
  You are a research assistant. Cite sources for every claim.
tools:
  - type: agent_toolset_20260401
YAML
```

The delimiter is quoted as `<<'YAML'`, which disables variable expansion inside the body. This example creates an agent, a resource in beta.